MCP tunnels on Claude Enterprise split the work between two groups. The organization's infrastructure team runs the tunnel software inside the organization's own network. Once that is in place, members use the private MCP servers as custom connectors in Claude. Anthropic describes this arrangement in the Claude changelog entry that announced general availability of MCP tunnels.